**Worked example: proving a fix in the Anthropic Ruby SDK**

Suppose a contributor to anthropic-sdk-ruby patches code under `resources/*` that is shared by the GA and beta APIs. The patch changes both the outgoing request and the streamed result. The repository's CLAUDE.md shapes the work as follows.

The generated resource tests can't prove the fix, because they only check shapes against the mock server. The new tests go in `test/anthropic/resources/messages/streaming_test.rb`, and since the code is shared, in its `beta/` twin as well.

For the request, the test asserts on exactly what goes over the wire. One option is WebMock's `assert_requested(…) { |req| … }` paired with a real `assert_*` call. The pairing matters: plain `webmock` is loaded, so `assert_requested` alone doesn't count towards `prove_it!`, the setting that requires an assertion in every test. The other option captures the request with middleware:

```ruby
request_options: {middleware: ->(req, nxt) { … }}
```

For the stream, the test serves literal SSE (server-sent event) bytes and checks `accumulated_message`.

Next the contributor confirms that the tests fail without the patch and pass with it. The project has seen a vacuous test before: a lookup table was mostly deleted while a "covering" test stayed green, as its inputs took a default path. Pattern assertions need the pin:

```ruby
assert_pattern { actual => ^expected }  # compares
actual => expected                      # merely binds
```

The PR holds this one logical change against the current default branch, with formatting-only churn in a separate commit. Its description covers the fault, the change, the failing-then-passing tests, any manual checks and what the sibling SDKs do, because the change shows on the wire. Anything unverified, such as having no cloud credentials, is stated openly.